**Can I reuse a customer's token for my own or another customer's requests?**

*In Claude Platform linked billing (beta) I hold customer A's access token. I figured I could set `bill_to: "self"` to cover a request myself, or name customer B's user profile. Both fail.*

A customer's access token doesn't allow either use, and the Claude API answers each with `400 invalid_request_error` and no error code. For `bill_to: "self"`, change the credential: requests that you pay for go out as your operator service account, the service account that operates your OAuth app. For the profile mismatch, name only the profile of the customer whose token you're sending, so A's token goes with A's profile and no other.